**Reading and changing RBAC membership with the Anthropic TypeScript SDK**

Role-based access control (RBAC) appears in the beta organization API of the Anthropic TypeScript SDK as two neighboring resources, groups and roles. Both sit under `client.beta.organization`, where `client` is the SDK client. In the signatures below, `{ ...params }` stands for the request's parameters object.

A group's membership is handled by `client.beta.organization.rbacGroups.members`, which has three methods. Calling `list(rbacGroupID, { ...params })` sends GET /v1/organizations/rbac_groups/{rbac_group_id}/members and yields a `BetaRBACGroupMembersPageCursor`. Calling `add(rbacGroupID, { ...params })` sends POST to that same path and yields the new `BetaRBACGroupMember`. The third method breaks the pattern: `remove(userID, { ...params })` takes the user's ID as its positional argument rather than the group's. It sends DELETE /v1/organizations/rbac_groups/{rbac_group_id}/members/{user_id} and yields a `BetaDeletedRBACGroupMember`.

Roles are read through `client.beta.organization.rbacRoles`. One role comes from `retrieve(rbacRoleID)`, whose signature has the role ID alone and no parameters object. It maps to GET /v1/organizations/rbac_roles/{rbac_role_id} and returns a `BetaRBACRole`. The collection comes from `list({ ...params })`, which maps to GET /v1/organizations/rbac_roles and returns a `BetaRBACRolesPageCursor`.

A role's permissions are a separate sub-resource with their own call, `client.beta.organization.rbacRoles.permissions.list(rbacRoleID, { ...params })`. That call requests GET /v1/organizations/rbac_roles/{rbac_role_id}/permissions, and its result is a `BetaRBACRolePermissionsPageCursor`.

```ts
const org = client.beta.organization;

const role = await org.rbacRoles.retrieve(rbacRoleID);
const permissions = await org.rbacRoles.permissions.list(rbacRoleID, { ...params });
const members = await org.rbacGroups.members.list(rbacGroupID, { ...params });
```